The reliable knowledge cutoff of a Claude model is the date through which its knowledge is most extensive and reliable. For Claude Opus 4.6 that date is May 2025. The model also has a second date, the training data cutoff, which is August 2025. The two values are separate specifications of Claude Opus 4.6, and the training data cutoff falls three months later.